**Decision guide: does AI Fluency for Scientists fit, and which section answers your need?**

*Check the fit first.* AI Fluency for Scientists is a Claude Academy course in beta, aimed at working life scientists in bench, computational or clinical roles. Newcomers to AI can take it, since no experience is needed. Expect roughly 3 hours across 40 lessons of 2 to 7 minutes, most of them exercises you do in Claude. Anyone who needs a completion badge should know that this course has none.

*Then match your situation to one of its six sections.*

- You haven't decided how to collaborate with AI or what to share: **Lay the groundwork**.
- The AI knows nothing about your research: **Give AI the context and goals it needs**.
- You want practices that carry over to any AI tool: **Build good habits for working with AI**, which gives seven of them.
- The AI only helps while you sit with it: **Learn to work agentically**. In a chat you direct every step, so time is saved only while you are present. Working agentically means handing over an entire workflow and checking whether the result can be trusted.
- You want a first-hand sense of how far AI can go today: **Find the edge of Claude's evolving capabilities**.
- A new model has come out and you can't tell whether it matters: **Set benchmarks for the progress that matters to you**. Public scores say little about your own work, so you build a repeatable personal benchmark that shows in minutes whether a new model does better on the tasks you care about.